**First checks when MCP skills don't appear**

Skills that a Model Context Protocol (MCP) server should provide sometimes fail to show up in Claude Code. Look at whether your setup is supported, at the approval, and at the `claude --debug=mcp` log. Feature flag fetching may also be off because of a variable. Run `/status` to find out: a **Features** row that names one, `DISABLE_TELEMETRY` for example, means you should unset it and restart Claude Code to get fetching turned on.